**Who can set the default model centrally?**

*I was just made a Claude Tag admin. Can I set one default model for the entire company's Slack, or is that above my role?*

The organization-wide default belongs to an Owner. The default model is the one new Claude Tag threads start on, and Claude Tag admin settings let it be set at different scopes depending on role. An Owner can set it for the whole organization, for one workspace, or for one channel. As a Claude Tag admin, you can set it for a workspace or a channel. For a company-wide default, then, ask an Owner to make the change. Claude Tag is available on Team and Enterprise plans.